A routine codebase and a critical one do not have to be reviewed at the same depth. An admin can give the first a quick pass and the second a deep review by picking a level repository by repository, from Quick, Standard (the default), or Deep. According to Anthropic, reviews are high quality whichever level is chosen. This per-repository setting is part of Code Review, the Claude Code feature that reviews pull requests.